Each quarter, an engineer at a solar-panel monitoring company produces a report titled "Everything Claude can touch on GitHub." His plan this time is to read the granted repositories programmatically for each team's Slack setup and paste the output in as the complete answer.

The Claude Tag API (beta, Claude Enterprise organizations only) supplies part of that. Given the `capp_` ID of a Claude Tag Bundle, which gives Claude GitHub access where it is attached in Slack, one request returns the write access list in `repositories` and the read-only list in `read_only_repositories`. Reading needs an Enterprise Admin API key with the `read:claude_tag` scope.

Those two lists aren't a full audit, though. Some of a Bundle's access appears in neither of them, access to a personal account's repositories being one example. The report should present the output as listed repositories and note that the Bundle may reach more.